Running an AI fluency workshop for teachers calls for slides to present, guidance for the person facilitating, and exercises for the participants. A pK–12 educator can get all three without building them from scratch: the deck, its facilitator guide, and a learner workbook of grade-band exercises make up the ready-to-run kit in Claude Academy's AI Fluency for pK-12 Train the Trainer course.